If `claude --continue` passes over the conversation you worked on last in the Claude Code CLI, check whether you hid it in the session picker. While feature-flag fetching is on, the command ignores such a session, and it becomes eligible again once you restore it or send it a message. Hiding a conversation this way is also no method for keeping it, since its transcript is deleted under the retention sweep rules all the same. Both behaviors belong to archived sessions, the ones you mark with `Ctrl+E` in the picker.